A QA engineer named Tomás tests an internal policy assistant by comparing its replies with reference text, character for character. Nearly everything fails, because the assistant rearranges sentences and adds helpful context.

Grading by a judge model suits this problem, and the Claude Cookbook's Retrieval Augmented Generation guide (July 2, 2024) demonstrates it. In its recorded end-to-end evaluation, Claude 3.5 Sonnet compared each Generated Answer with a reference Correct Answer and graded substance, not wording. Answers that were phrased differently, ordered differently or longer were marked `true` in `<is_correct>` tags under two conditions: they contradicted nothing in the Correct Answer, and they omitted no critical information.

One answer about Voyage embedding similarity presented its points in a slightly different order with extra explanation, and it passed. Tomás can replace his string comparison with a judge that checks those same two conditions.